**The signature line of an Access Transparency log checkpoint**

The signature line of a checkpoint, the signed note published by the Compliance API's Access Transparency transparency log (beta), ends with a base64 value that decodes into two parts. Its first 4 bytes are the `key_hash` of the signing key, and they identify the entry of the verifier key set to verify with. All remaining bytes are the signature. What the signature covers is the note body, meaning every byte before the checkpoint's blank line, with the body's trailing newline included.